**Q: I've done a lot of data integration, and normally I'd keep only the cleaned-up key. Why do Claude for Manufacturing payloads hold identifiers twice?**

The two forms serve different purposes. In the plugin's handoff contracts, which define the data passed from one skill to another, any field holding one of the six join keys carries both the normalized key and the source system's verbatim value, never only one. The normalized form is what joins records. The verbatim form is what a plant person recognizes and searches for. The contracts README calls this rule "Identifiers carry both forms," and the join-key ladder is kept in `skills/data-consolidate/reference/join-keys.md`.